**The advisor strategy**

The advisor strategy is a multimodel design on Claude Platform in which a lower-cost Claude model can consult a second model, the advisor. It fits one situation: the lower-cost model stalls only on hard decisions. An advisor that is never consulted can't help, so two checks come first. Price the advisor's model running alone at low effort, and measure the consult rate, meaning how often your model actually turns to the advisor.